**I assumed Anthropic switches Claude Code features on and off remotely for everyone. Our developers run with telemetry off, so why did a feature change the moment they upgraded?**

Not every session receives feature flags from Anthropic. Claude Code sessions that don't fetch them, including sessions with telemetry turned off and sessions on a cloud provider, fall back on the flag defaults built into the installed version. Those defaults travel with the release. If a new Claude Code version changes one of them, affected developers get the new behavior as soon as they upgrade, with no error to signal it and no change needed at your LLM gateway. Pinning the version with `requiredMaximumVersion`, or `DISABLE_UPDATES` if you distribute Claude Code yourself, keeps those defaults fixed.